**Q: Where do I find the task ID and saved script path for a dynamic workflow in the Python Agent SDK, and can I build production code on it?**

A: The Workflow tool result mentions both in plain text. It arrives as a `ToolResultBlock` inside a `UserMessage` when Claude launches a Claude Code dynamic workflow, and regexes can extract the values from that block:

```python
SCRIPT_PATH_RE = re.compile(r"Script file: (.+?\.js)")
TASK_ID_RE = re.compile(r"Task ID: (\S+)")

text = block.content if isinstance(block.content, str) else str(block.content)
if match := SCRIPT_PATH_RE.search(text):
    script_path = match.group(1)
task = TASK_ID_RE.search(text)
task_id = task.group(1) if task else "?"
```

Be cautious about depending on it. This scraping is a demo convenience, not a stable API, so have your code handle the case where a pattern finds no match.